`platform.claude.com/keys/workload-identity?tab=history` opens the authentication history page of the Claude Console, the first stop after Anthropic rejects a Microsoft Entra token. The Claude API's own reply, a `401` with the message `Authentication failed`, is opaque, whereas this page gives the deny reason. The next step in troubleshooting Workload Identity Federation is to decode the Entra-issued token and compare claims such as `iss`, `aud` and `ver` with your federation issuer and rule.